**How Glean's components relate to one multi-step task**

Suppose a team wants an AI agent to carry out a job that has several steps and touches more than one of the company's apps. Glean, a partner product in the Claude Marketplace, describes several components in its listing there that bear on such a job.

1. **The agent.** The team either builds a Glean Agent or uses an existing one. Glean Agents are the part of Glean that completes multi-step tasks and takes action across connected apps. They do so by pairing Claude's reasoning with company context.

2. **The context.** Glean's Enterprise Graph links company knowledge to the people, projects and decisions behind it. Glean's listing says this helps Claude understand how work gets done, and presents it under the heading "Ground AI in company context."

3. **The model access.** Claude models are made available through Glean Model Hub.

4. **The model choice.** Glean Intelligence matches tasks to models, weighing performance and cost.

5. **The view of usage.** Glean Intelligence also gives the team visibility into its AI usage.

Each name answers a different question about the job. Glean Agents concern what gets done, the Enterprise Graph concerns how company knowledge is tied to people, projects and decisions, Model Hub concerns how Claude models are reached, and Glean Intelligence concerns which model fits the task and what usage looks like.